A data analyst built a personal plugin in Claude and passed it around, and her department's administrator now wants to know how far it has spread before a team handover. For a member-owned Plugin, the Claude API's beta List Plugin Shares endpoint lists the shares its owner has given:

```
GET /v1/organizations/plugins/{plugin_id}/shares
```

Results arrive most recently granted first, so the analyst's latest share leads the list. A share can have one of three kinds of recipient: every member of the organization, an RBAC Group, or one member. The list therefore covers a company-wide share, a share to a group and a share to an individual colleague alike. Organization-owned Plugins have installation settings, listed by a different endpoint, that say which members they are for.